Under `phone:write`, the Zoom plugin for Claude (anthropics/knowledge-work-plugins) lists APIs for audio items, line keys, caller ID and call blocking. For audio, this Zoom classic OAuth scope is associated with "Add audio items", "Update an audio item", "Delete an audio item" and "Add an audio item for text-to-speech conversion". It also covers batch updating and deleting line key settings, adding and removing users' customized outbound caller ID phone numbers, and adding or deleting an extension's inbound block rule.